Calling a Claude Code Discord plugin bot by a nickname such as "hey claude" can count as mentioning it. In a channel with `requireMention: true`, the bot already responds to an `@botname` mention entered via Discord's autocomplete and to replies on its recent messages. A third route is a list of regexes, any of which triggers the bot on a match. That list is `mentionPatterns`, set for example like this:

```
/discord:access set mentionPatterns '["^hey claude\\b", "\\bassistant\\b"]'
```